**"Contact your admin" at login, or a prompt to buy seats, after a migration**

Migrated users who are told at login to contact their admin may belong to an organization that bought Claude Enterprise through the AWS Marketplace and has too few seats. The same shortage looks different for a plan bought directly from Anthropic: an error appears in organization settings and prompts the admin to purchase additional seats. Both messages arise when domain claiming, the Enterprise feature for migrating personal Claude accounts on a verified domain, brings in more users than the organization has available seats.